No fee from Anthropic doesn't mean no spending. Anthropic accesses your bucket from its own regions for reading and writing, which can change your network transfer costs, and your cloud provider also invoices storage, reads, writes and key operations. These provider charges are the expense of running Enterprise Frontier Safeguards, the beta feature on Claude Models on Google Cloud (Anthropic managed) that Anthropic itself doesn't bill for.